Building agents that can carry long-running tasks at higher performance, without running into context limits or dropping critical information, was the goal Anthropic stated for a release on September 29, 2025. Anthropic tied that goal to Claude Sonnet 4.5, then its newest model. The release added two context management capabilities to the Claude Developer Platform. One, which removes stale tool output from the context window, is called context editing. The other, which keeps information in files outside the window, is the memory tool.